**What context does my MCP App get when it's opened from Claude's Artifacts page?**

*I assumed the app would pick up the user's current chat when they click its tile. Is that how it works?*

It isn't. A view is one rendered instance of your MCP App's UI in Claude. When someone opens the app from an entry point, such as its tile on the Artifacts page, the view begins without any request from the user and without an existing conversation.

On the web, each open from an entry point starts a new conversation. Design the view so that it's useful from a blank start, with no earlier messages to draw on.